**Q: Is there a typical number of points a Claude model loses at `low` effort? I'd like one figure for planning.**

No single figure holds, because the loss varies with model and task. Anthropic's measurements:

- Claude Fable 5.2, `high` to `low`: 3.3 points lower on DeepResearch Bench II, where `high` cost 3.2 times as much, and 4.3 points lower on an internal defect-search benchmark for 37% less.
- Claude Opus 5.5, `medium` to `low`: 34 points lower on that same defect-search benchmark for about a fifth of the cost, and 13.3 points lower on DRACO.

The two research results (DeepResearch Bench II and DRACO) involve different models on different benchmarks, so they show that the answer varies without explaining why. Measure the model you ship.